**Why a session-creation call on Amazon Bedrock can fail over the sandbox**

A request to create a Claude Managed Agents session on Amazon Bedrock can wait for the sandbox and then fail when the sandbox does not start. That outcome is possible when the session has neither an S3 resource nor an S3 skills folder and the request contains `initial_events`. By contrast, a session with an `s3_mount` or `s3_object` resource does not wait. Both rules describe the beta Create Session endpoint, POST `/anthropic/v1/sessions`.